**Why is a Mac running Claude Desktop on 3P contacting Ubuntu servers? We don't run Linux here.**

The requests come from the virtual machine that runs the shell commands of tasks in Claude Desktop on third-party (3P). Roughly once a day while it's running, it looks for security updates to its own operating system over HTTPS, port 443. The host depends on the device's processor:

| Device | Hosts |
| - | - |
| x64 | `archive.ubuntu.com`, `security.ubuntu.com` |
| Arm, including Macs with Apple silicon | `ports.ubuntu.com` |

Before Claude Desktop 19.9903.0, the virtual machine uses HTTP on port 80 for these hosts instead. Blocking them leaves tasks working, but its operating system then updates only when an app update brings a new virtual machine version.